Suppose an Admin on a Claude Team or Enterprise plan invited the wrong person and wants to take the invitation back. The mistake matters because a pending invitation occupies an available seat immediately, even before the invitee accepts it. Revoking it starts in Organization settings > Members, under the "Pending" tab. Once the invited person is found in that list, the choice that cancels the invite is "Remove from team."